Answers to the question "how did you hear about us?" can add qualitative color to a marketing report, but they should not be relied on as numbers. This way of assigning credit for conversions to marketing touchpoints is called self-reported attribution. The view that it helps qualitatively and is unreliable quantitatively comes from the performance-report skill in Anthropic's Marketing plugin, found in the GitHub repository anthropics/knowledge-work-plugins.